**`requires_action` can appear at the budget**

`requires_action` is what an `idle` Claude Managed Agents session (beta) reports at its budget if a tool call is waiting at the same time. Without a waiting tool call, the same session reports `idle` with `budget_reached`. In both cases the session's open workflow runs, which are executions of programs the agent wrote to run many agents, are paused. Seeing `requires_action` therefore doesn't rule out that the budget has been reached.